Version 10.0.1 of the Anthropic C# SDK (2025-11-18) started sending eight request headers from the client:

- `User-Agent`
- `X-Stainless-Arch`
- `X-Stainless-Lang`
- `X-Stainless-OS`
- `X-Stainless-Package-Version`
- `X-Stainless-Runtime`
- `X-Stainless-Runtime-Version`
- `X-Stainless-Timeout`

One more header in that family, `x-stainless-retry-count`, was not part of the 10.0.1 list. Its addition was listed later, under version 12.0.0, released on 2025-12-10.